Five more minutes is how long an already issued Keycloak token can keep working after an administrator acts to stop an agent of a self-hosted Claude Managed Agents deployment. The exception is an MCP server that introspects the token each time. In a realm that accepts the deployment's workload authorization grants, the action that stops the agent is to disable every user named by the deployment's operator.